**Q: Our product manager wants a one-line status for using Claude via Apple's Foundation Models on iOS 27. Is it stable on the newest models and experimental on the rest, or what?**

Write "beta, on every model." No split exists between newer and older models. Claude for Foundation Models, the Swift package that plugs Claude into Apple's Foundation Models framework, runs on the Claude API's Messages API, and that support is listed as beta for all models. `claude-opus-5-6`, `claude-sonnet-5` and `claude-haiku-4-5-20251001` carry the same status. The package targets the server-side language model API that Apple introduced in the OS 27 betas (iOS, macOS, visionOS and watchOS 27), and APIs might change during the beta, so tell your manager to plan for some rework.